Whether a missing AI addendum blocks a vendor deal depends on the use case's tier: at Elevated or High it is a blocker, while at Standard it is acceptable. The stated reason is that a DPA handles data protection obligations and leaves four matters open, namely training on the customer's data, notice of model changes, liability for AI outputs and notification of AI system failures. The advice is to request an addendum, or at least negotiate AI-specific terms at the next renewal. That is the AI addendum gap check in vendor-ai-review, from Anthropic's claude-for-legal repository.